**Worked example: calling a private MCP server from the Messages API in Python**

Suppose an MCP server with a `hello` tool runs in your network, and an active MCP tunnel (research preview on Claude Platform) exposes it under the subdomain `echo`. The MCP connector, the Messages API beta feature for remote Model Context Protocol servers, makes the call with Claude Opus 5.6:

```python
client = anthropic.Anthropic()

response = client.beta.messages.create(
    model="claude-opus-5-6",
    max_tokens=1000,
    messages=[{"role": "user", "content": "Use the hello tool to greet tunnel."}],
    mcp_servers=[
        {
            "type": "url",
            "url": "https://echo.YOUR_TUNNEL_DOMAIN_HERE/mcp",
            "name": "echo",
        }
    ],
    tools=[{"type": "mcp_toolset", "mcp_server_name": "echo"}],
    betas=["mcp-client-2025-11-20"],
)

print(response)
```

A single value here is specific to the tunnel: `url`. The rest of the body and the `anthropic-beta` header follow the ordinary MCP connector format. The beta shown, `mcp-client-2025-11-20`, belongs to the connector. The Tunnels API has its own beta, `mcp-tunnels-2026-06-22`.

The URL splits into two parts. Its host follows the pattern `<subdomain>.<your-tunnel-domain>`. Its path is whatever the upstream server listens on, because the proxy forwards paths unchanged. `/mcp` fits FastMCP's `streamable-http` transport, and another server might want `/` or a custom path.

The `mcp_toolset` entry refers to the server through `mcp_server_name`, which repeats the `name` value `"echo"`.

Send the request in the workspace where the tunnel was created, using any one of these credentials:

- a CLI sign-in token for that workspace
- a Workload Identity Federation token for that workspace, scoped `workspace:inference` or `workspace:developer`
- a Developer API key scoped to that workspace
- an organization-scoped Developer API key, with the `anthropic-workspace-id` header naming that workspace